`mediaParams` is the single object that holds the complete Zoom RTMS media configuration in the RTMS media types reference of the partner-built Zoom plugin, part of Anthropic's knowledge-work-plugins repository. It has five keys, one for each media type: `audio`, `video`, `deskshare`, `transcript` and `chat`. Screen share does not sit inside `video`. It has its own block, and that block is named `deskshare`.

```javascript
const mediaParams = {
  audio: {
    content_type: 1,  // RTP
    sample_rate: 1,   // 16kHz
    channel: 1,       // Mono
    codec: 1,         // L16 (PCM)
    data_opt: 1,      // Mixed stream
    send_rate: 20
  },
  video: {
    codec: 7,         // H.264
    resolution: 2,    // HD 720p
    fps: 25,
    data_opt: 3       // Single active speaker
  },
  deskshare: {
    codec: 5,         // JPG
    resolution: 2,    // HD
    fps: 1
  },
  transcript: {
    content_type: 5,  // TEXT
    src_language: 9,  // English
    enable_lid: false
  },
  chat: {
    content_type: 5   // TEXT
  }
};
```